**Overriding infrastructure settings in the re:Invent 2025 coding agent demo**

Changing a resource name prefix, a VPC or a log retention period in Anthropic's long-horizon coding agent demo for AWS re:Invent 2025 is done at deploy time, by passing a key and value to the CDK command line:

```bash
cdk deploy -c key=value
```

The keys listed for this are `logRetentionDays`, `agentRuntimeId`, `agentCoreRoleName`, `vpcId`, `environment` and `projectName`. ONBOARDING.md in the archived, unmaintained riv2025-long-horizon-coding-agent-demo repository calls them the CDK context variables, and it warns that a direct deploy with none of them creates a new VPC and attaches policies to the wrong role.